**User messages that arrive with no wait call to answer**

A wait call's answer is where an application using async tools in the Claude API places Anthropic's recommended instruction telling Claude to reply to the user. A user's message can also arrive while Claude is calling other tools. No wait answer exists then, so the instruction has no place to go, and on models that support async tools Claude's reply often doesn't reach you. If the message can wait, keep it until Claude calls only `wait` or ends its turn. Separately, text that Claude writes before a `wait` call doesn't always reach you as a `text` block.